**Q: What ratios does the initiating-coverage skill compute from the historical statements, and how does it define FCF and ROIC?**

They appear on the "Historical Metrics" sheet built in Task 2 of the initiating-coverage skill, part of the equity-research plugin in Anthropic's anthropics/financial-services repository. Free cash flow (FCF) is defined as CFO, meaning cash from operations, minus CapEx, and the FCF margin is calculated alongside it. ROIC, or return on invested capital, is an approximation: NOPAT (net operating profit after tax) / Invested Capital. The sheet also calculates year-over-year revenue growth and the gross, EBITDA, operating and net margins. Two balance sheet ratios complete it, the Debt/Equity ratio and the current ratio, which is Current Assets / Current Liabilities.